**A book-length request from Python that continues on its own**

To get very long output from `claude-opus-5-6` in Python without managing resumption tokens, configure the client once and stream as usual:

```python
from anthropic import Anthropic, BetaAutoResumeMiddleware

client = Anthropic(middleware=[BetaAutoResumeMiddleware(max_resumes=3)])

with client.beta.messages.stream(
    model="claude-opus-5-6",
    max_tokens=32768,
    messages=[{"role": "user", "content": "Write a 20,000-word history of sailing."}],
) as stream:
    response = stream.get_final_message()
```

The SDK sends up to three resuming requests for the turn and supplies the beta header, so the call has no `betas` or `resumption` argument. The final message still needs a check, because hitting that cap or receiving no token can leave it incomplete. The middleware automates Resumable Messages, a Claude API beta.